**Q: My Claude batch came back with just three refusals out of the whole lot. Do I really have to spin up another batch and sit around waiting for it?**

No. A second batch is one way to retry, but direct requests work too. When only a few requests in a Message Batch end with the stop reason `refusal`, send them to another model as normal Messages API requests, and you skip the wait that asynchronous batch processing involves. You still need your own copies of the three prompts, since batch results leave out the original request. Look each one up by the `custom_id` on its result entry and send it to the other model, for example `claude-opus-4-8`.